**Q: Which hooks does Token Weather use, and do subagents trigger updates?**

The Token Weather mod for Claude Code uses three hooks, and subagent turns are skipped.

| Hook | Role |
|---|---|
| `session.start` | Takes a first reading, so the band shows before the first turn. |
| `turn.complete` | Takes a reading after each main-loop turn and ignores subagent turns. |
| `ui.render` with `{component: "AbovePrompt"}` | Draws the band as one line. |

Two of the hooks collect context-window readings and the third displays them. Because readings are taken on `turn.complete`, the band updates once per turn and does not change while a turn is running.